`api_key_requester_unconfirmed` and `sandbox_egress_restricted` are two error codes that the Claude API's Remove User endpoint (`DELETE /v1/organizations/users/{user_id}`) can return. Both come with HTTP status 403. Each one is delivered as the value of `error.details.error_code` in the response body of a failed attempt to remove a member from the organization.